**Which npm package do I need for Claude Platform on AWS in TypeScript?**

Install `@anthropic-ai/aws-sdk`, the TypeScript package for Claude Platform on AWS, the service Anthropic operates through AWS infrastructure:

```bash
npm install @anthropic-ai/aws-sdk
```

The client is the package's default import, `AnthropicAws`:

```typescript
import AnthropicAws from "@anthropic-ai/aws-sdk";

const client = new AnthropicAws();
```

Constructing it with no arguments relies on two environment variables, `AWS_REGION` for the AWS region and `ANTHROPIC_AWS_WORKSPACE_ID` for your Claude workspace, and neither one has a default. From there the client behaves like the regular first-party Anthropic client. Pass bare model IDs such as `claude-opus-5-6`, without the `anthropic.` prefix that Amazon Bedrock uses.